**I know a document exists, but Claude's "Ask Your Org" project never mentions it. How do I figure out why results are missing?**

When enterprise search results on a Team or Enterprise plan seem incomplete, verify that the relevant service is connected, that you authenticated with it successfully, and that you have permission to access the content in the original system. Then tighten the question: say which tools to search, add a date range or specific keywords, or split a complex query into smaller pieces.

If a connected tool isn't working at all, go to Settings > Connectors to check its authentication status, and try disconnecting and reconnecting that connector.